A DevOps engineer named Marcus has an Admin API key stored in his team's secrets vault, and he plans to reuse it in a script that reports where a federation rule is turned on in the Claude API. That plan will not work.

The List Federation Rule Workspaces endpoint, `GET /v1/organizations/federation_rules/{federation_rule_id}/workspaces`, requires an OAuth access token that carries the `org:admin` scope. Admin API keys are not accepted by this endpoint. Marcus needs to change the credential in his script: he obtains an `org:admin` token from `ant auth login --scope org:admin` or from a workload identity federation rule, and he sends it as the bearer value in the `Authorization` header.